Two rate limits apply when reading Security posture results through the Compliance API: the shared Compliance API limit and the endpoint's own limit, which is lower. Exhausting either one causes the request to be rejected, and reading `error.message` shows which of the two ran out. The right response is to hold off as long as `retry-after` indicates. The rejection arrives as status 429 with `error.type` set to `rate_limit_error`.